The link between a Claude API user profile and the end customer's Anthropic organization is the second thing to check when a zero data retention (ZDR) status isn't `active`. An end customer is a platform's customer who applied to Anthropic for ZDR. Having first asked about the state of the application, the platform next asks whether the customer linked the user profile to the very organization that Anthropic approved.